An employment lawyer who has a privileged investigation memo sometimes has to pass its contents to readers who should not see the complete privileged work product. Anthropic's claude-for-legal repository on GitHub handles that situation with a skill that drafts a reduced summary tailored to the reader, whether that reader is HR, leadership or outside counsel. The skill is named `investigation-summary`, and it belongs to the Employment Counsel plugin, whose identifier is `employment-legal`. Its starting material is the privileged memo itself.